On Claude Platform, the multisession pattern of the memory tool walks through one concrete way to build agents that span multiple sessions. It addresses a design goal for such agents: the state artifacts they keep should be designed so that context recovery is fast when a new session starts. Anthropic's engineering article "Effective harnesses for long-running agents" is a related reference on the same topic.